Only the three most significant companies get updated when many watchlist companies have filed at once in the Research Desk's weekly memo run. The trigger is a 10-K or 10-Q filed since the desk wrote its note on the company. The focused update that follows covers refreshed numbers, risk changes and a revised company note in desk memory. This rule is step 3 of `research-desk/prompts/memo_task.md`, from the Claude Managed Agents workshop sample in Anthropic's anthropics/cwc-workshops repository.